The dispatch input in Claude Code agent view (research preview) is the field at the bottom where you write prompts for new background sessions, and it has its own editing keys. `Shift+Enter` and `Ctrl+J` each insert a newline. `Ctrl+G` opens the prompt in your `$VISUAL` or `$EDITOR`. `Tab` browses all subagents when the input is empty and otherwise applies the highlighted suggestion. `Ctrl+Y` restores the text you last cleared, or removed with `Ctrl+K`, `Ctrl+U`, or `Ctrl+W`. That saved text is gone when agent view exits.